**Q: The 3-statement-model skill has two ratios comparing debt with equity, and they look alike to me. What's the difference?**

A: They share a numerator, Total Debt, and differ in the denominator. The 3-statement-model skill in Anthropic's anthropics/financial-services repository defines Debt / Total Cap as Total Debt / (Total Debt + Equity), and says it measures capital structure. Debt / Equity is defined as Total Debt / Total Equity and measures financial leverage. The first compares debt with debt and equity added together, while the second compares debt with equity alone. Both appear among the skill's core credit metrics for the Balance Sheet tab, which Claude adds only when the user asks for credit analysis or the template explicitly requires it.